**Returning to the bootstrap server after an outage**

The settings service at Noor's engineering firm is healthy again, but Claude Desktop on staff laptops still runs on the emergency profile that she deployed, with a shared stand-in credential.

That service is a bootstrap server, the HTTPS endpoint that returns each user's configuration as JSON. During the outage, Noor set `bootstrapEnabled` to `false` and put an inference connection in the profile, so the app keeps using the profile until she reverses the change:

1. Set `bootstrapEnabled` to `true`.
2. Remove the inference keys from the profile.
3. Have users restart Claude Desktop.
4. Then revoke the temporary credential, if one was created.

If the organization uses the Enterprise Admin Console, users should save unsent messages outside the app before this restart, because they lose them when the app returns to the console.